Before a spring launch, a campaign manager has budget to produce one concept properly. He has three possible angles and no evidence about which one his audience will respond to, and he would rather find out before the production money is spent.

Anthropic says its marketing teams use Claude for this stage of campaign planning. Claude generates multiple creative variations quickly, and the teams use those variations to test different messaging approaches. The testing shows what resonates with target audiences, and by Anthropic's account it happens before resources are committed to production. The order of steps is variations first, message testing next, and production spending only afterward. This is Anthropic's description of its own practice in its Enterprise AI Transformation Guide.